# Three assumptions that break a Claude Tag sync client

Clients of the Claude Tag API (beta, available to Claude Enterprise organizations only) can misread Slack data in the following ways.

## "Everything in the channel list is an ordinary channel"

Group direct messages are listed too, since Claude's use in one sets it up like a channel, with an ID and a readable object. Neither the form of its Slack ID nor any field distinguishes it. The client learns the truth from the error message when a change is rejected.

Expect `400` when sending settings through setup or an update, attaching a Claude Tag Bundle, removing it, or requesting setup for one that isn't set up. Two requests succeed on one that is set up: setup with no settings object (`200`, like a read) and detaching a Bundle that a person attached.

## "`slack.workspace_id` always names a workspace"

A channel shared with a whole Enterprise Grid, Slack's grouping of a company's workspaces, can be stored under the Grid's Slack org ID, which begins with `E`. The field is `slack.workspaceId` in Java, `slack.workspaceID` in PHP and `Slack.WorkspaceID` in C# and Go. To fetch these channels, give List Slack Channels that org ID as `slack_workspace_id` (`slackWorkspaceId` in Java, `slackWorkspaceID` in PHP, `SlackWorkspaceID` in C# and Go).

## "A `404` means the workspace isn't ours"

A workspace owned only through a Grid returns `404` until it is set up: for the Slack ID filter on List Slack Workspaces, for its channel list, and for lookups of its channels that aren't set up. Setting up a channel there is still possible. It sets up the workspace too, with no settings, and the API then treats that workspace like any other.